Rhys Reid writes bioinformatics pipelines and does most of his work in the terminal with Claude Code. He wants Claude to pull protein families and neighboring genes from a public metagenome database while he edits his scripts, but he isn't sure where the setup begins.

For mgdb, the metagenomic database plugin, setup starts outside the terminal. To use mgdb in Claude Code, he has to add it on claude.ai first. Rhys signs in to claude.ai with his Claude account, adds mgdb there, and then turns to Claude Code. Because mgdb is in beta and has hourly limits, he keeps those in mind when he plans how many lookups a session will need.